Logs from a test-writing agent puzzle its developer. The fast model appears to ask the stronger model for help, yet the call contains no question at all. He suspects a bug and starts planning code to fill in a prompt and to trigger the consultation himself.

An empty call is normal for the advisor tool, a beta feature of the Claude API enabled with the header `advisor-tool-2026-03-01`. Once the `advisor_20260301` tool is in the `tools` array, the executor model (the one doing the task) determines when to call the advisor model, as it would with any other tool. It does so by emitting a `server_tool_use` block with `name: "advisor"` and an empty `input`.

The work is divided deliberately: the executor signals only the timing, and the server supplies the context by giving the advisor the executor's transcript. The developer has no question field to populate.